Custom tools and tool confirmations put your code in the middle of an agent's turn. When a self-hosted Claude Managed Agents session reaches a custom tool call or asks for a tool call to be confirmed, it pauses, and only your code can answer. A client sees the pause as a `session.status_idle` event whose `stop_reason.type` is `requires_action`. In Python, the read loop checks that value so that it doesn't exit during the pause:

```python
if event.type == "session.status_idle":
    if event.stop_reason.type != "requires_action":
        break
```